**A file watcher that outlived the restart**

Carmen, an embedded developer, restarted a Claude Code background session, expecting it to clear out a build watcher that Claude had launched as a background shell command. The watcher is still running.

This is the default: when a background session's process stops or restarts, the background shell commands and background subagents that Claude started carry over to its next process. To stop what has carried over, Carmen deletes the session:

```bash
claude rm <id>
```

Deleting also removes a worktree that Claude created for the session when that is safe, while the transcript stays available through `claude --resume`.

For the future, she can set `CLAUDE_CODE_DISABLE_BG_EXIT_HANDOFF` to `1`, which has a session's process stop the commands it started instead of carrying them over. Background sessions appear in agent view, which is in research preview.